Top-level effort and per-message effort are the two forms through which effort can vary during a conversation on the Claude Messages API, and they treat the prompt cache differently. Changing the top-level value mid-conversation can invalidate the whole cache or a part of it. The per-message form keeps the cache, with one condition: the model and the `thinking` settings in use must accept that form. It should not be assumed to work on every model or with every `thinking` configuration.